The ad-manager skill in Anthropic's Small Business plugin models a CSV path for accounts without an ad connector. Claude asks the owner to go to their ads platform, export the last 30 days as a CSV broken down by campaign, and send that file. Claude then returns its read of the account and the recommended changes, along with the exact clicks needed to make each one.